Get RBAC Group Claude Code Managed Settings, a beta organization endpoint of the Claude API, retrieves the Claude Code managed settings of one RBAC Group. The group is identified in the URL by the `rbac_group_id` path parameter, which follows the `rbac_groups` segment, and the HTTP method is GET.

```
GET /v1/organizations/claude_code/managed_settings/rbac_groups/{rbac_group_id}
```